Forcing designers to think about how to become directly embedded in software development was, in Andy Fang's judgment, what made one goal directionally very good, even though it did not go 100% smoothly. The goal asked designers to begin shipping code to production. It came out of an effort to get functions adjacent to engineering to adopt Claude too. Fang, a co-founder of DoorDash, described his company's experience with it to Boris Cherny in an Office Hours conversation.